**Q: I've written plenty of Claude Code slash commands, but now I need field defaults and details on `${CLAUDE_PLUGIN_ROOT}`. Where in the command-development skill should I look?**

You need two reference files from the plugin-dev command-development skill. For defaults, open frontmatter-reference.md, which has the complete YAML frontmatter field specifications: descriptions of all fields with types and defaults, when to use each one, examples and best practices, and validation and common errors. Usage of the `${CLAUDE_PLUGIN_ROOT}` environment variable is covered in plugin-features-reference.md. That file also addresses plugin command discovery and organization, the plugin command patterns (configuration, template and multi-script), integration with a plugin's agents, skills and hooks, and validation patterns and error handling.